**Which everyday Claude Messages API options keep full ZDR and HIPAA eligibility?**

*I'm new here. Do extras like citations or fast mode change my data handling?*

These platform features are marked a full "Yes" in the Messages API for zero data retention (both Legacy ZDR and Enterprise Frontier Safeguards ZDR) and for HIPAA readiness:

- Citations
- Search results (`search_results` source)
- Data residency (`inference_geo`)
- Effort (`effort`)
- Fast mode (`speed: "fast"`), where ZDR applies regardless of the speed setting
- Mid-conversation system messages (`role: "system"` messages), with nothing stored server-side after the response
- Token counting (`/v1/messages/count_tokens`)

For Legacy ZDR, a "Yes" extends to a Covered Model (a model that otherwise requires 30-day retention) only if your organization qualifies to use it that way.